Before a Claude Managed Agents definition goes live, a developer can inspect each field that would be applied without touching anything. That preview comes from adding `--dry-run -v` to the `ant` CLI's sync command:

```sh
ant apply --dry-run -v agents/<name>.md environments/<name>.yaml
```

Dropping the two flags makes the command real, so it prompts for approval and creates the agent and environment afterward. Later edits, such as a revised system prompt, need no separate update command, because a repeat of the same invocation applies them:

```sh
ant apply agents/<name>.md environments/<name>.yaml
```